# Which activation request do you send: Claude API or Claude Platform on AWS?

The beta method Activate External Storage verifies a pending storage bucket in your organization's own cloud account and makes it available. The path is the same on both platforms, while the host, the authentication and sometimes the ID differ.

| | Claude API | Claude Platform on AWS |
|---|---|---|
| Host | `api.anthropic.com` | `aws-external-anthropic.$AWS_REGION.api.aws` |
| Authentication in the example | Bearer API key | SigV4 signature with AWS credentials |
| `external_storage_id` | Starts with `estrg_` | Bucket ARN when `provider_config.type` is `aws`, otherwise an `estrg_` ID |

**Calling the Claude API directly?** Send an empty POST with your API key:

```bash
curl https://api.anthropic.com/v1/organizations/external_storage/$EXTERNAL_STORAGE_ID/activate \
    -X POST \
    -H 'Content-Length: 0' \
    -H 'anthropic-version: 2026-10-21' \
    -H 'anthropic-beta: efs-2026-10-01' \
    -H "Authorization: Bearer $ANTHROPIC_API_KEY"
```

**Working through Claude Platform on AWS?** Sign the request and include the session token and workspace ID headers:

```bash
curl https://aws-external-anthropic.$AWS_REGION.api.aws/v1/organizations/external_storage/$EXTERNAL_STORAGE_ID/activate \
    -X POST \
    -H 'anthropic-version: 2026-10-21' \
    -H 'anthropic-beta: efs-2026-10-01' \
    --aws-sigv4 "aws:amz:$AWS_REGION:aws-external-anthropic" \
    --user "$AWS_ACCESS_KEY_ID:$AWS_SECRET_ACCESS_KEY" \
    -H "x-amz-security-token: $AWS_SESSION_TOKEN" \
    -H "anthropic-workspace-id: $ANTHROPIC_AWS_WORKSPACE_ID"
```

**Which value goes in `EXTERNAL_STORAGE_ID`?** It fills the method's only path parameter, the string `external_storage_id`. Use the ARN only when both conditions hold: the request goes through Claude Platform on AWS, and the storage's `provider_config.type` is `aws`. The ARN has the form `arn:<partition>:s3:::<bucket_name>`, and `<partition>` is the partition of the region the bucket is in. In every other case the ID is the one that starts with `estrg_`.